**On-call kit**

The On-call kit, at github.com/anthropics/oncall-kit, provides reference playbooks, templates and guided setup for an on-call channel. It is a related resource for teams that use Claude Tag to watch monitors and alerts in Slack, where Claude checks connected dashboards on a schedule or investigates alerts as they arrive in the channel.